**List Deployment Runs and Get Deployment Run (Claude API beta)**

List Deployment Runs and Get Deployment Run are the Claude API beta endpoints for reading deployment runs. Both are `GET` requests on a top-level path, `/v1/deployment_runs`, which is separate from `/v1/deployments`. The first lists runs, and the second returns the single run identified by `{deployment_run_id}`.

```
GET /v1/deployment_runs
GET /v1/deployment_runs/{deployment_run_id}
```